An administrator at a school-timetabling vendor signs in to his company's server through single sign-on, but now he needs the credential as a string that `curl` can send, so that he can halt a scheduling agent.

For a self-hosted Claude Managed Agents server, the terminal login command prints a single sign-on token when `-print-env` is added. He gives the command either the server's `https://` address or a port forward to `127.0.0.1`. Then, in a terminal that points at the server, he unsets `ANTHROPIC_API_KEY` and sets `ANTHROPIC_AUTH_TOKEN` to the printed token:

```bash
unset ANTHROPIC_API_KEY
export ANTHROPIC_AUTH_TOKEN="<token printed by the login command>"
```

His pause request then carries `Authorization: Bearer $ANTHROPIC_AUTH_TOKEN` instead of an `x-api-key` header. The token has to belong to an administrator or to the agent's creator, and his role qualifies.